**1 MB and 32 KiB: two caps on one skill file**

A skill delivered from an MCP server to Claude has one file with two size caps of its own. The whole file must fit in 1 MB, and the frontmatter must fit in 32 KiB when expressed as JSON. The file in question is `SKILL.md`, served through the MCP Skills extension. A successful test in Claude Code with a directly added server doesn't prove that the frontmatter is small enough, because that setup doesn't apply the 32 KiB cap.